A user who sees no identity provider on the Claude sign-in page, and for whom email and Google sign-in also fail, can be let in two ways: listing them in the provider's SCIM directory, or returning the provider to "Everyone at its domains". Hiding all of a domain's providers creates the same problem, so it's appropriate only when everyone signs in from the identity provider's app dashboard. In the split domains beta (centrally managed parent organizations, Enterprise plans and Claude Platform), this lockout occurs on domains where Require SSO is on.